**No thread in this project is hooked up to anyone's computer, yet the Compliance API won't delete it because of "sessions attached to it that this API cannot delete." What else could it be?**

A computer-connected thread is only one example. For projects in the new projects experience, `DELETE /v1/compliance/apps/projects/{project_id}` returns this 409 for any of three causes:

1. The project holds a session that the endpoint cannot delete. Besides a thread connected to the owner's computer, this includes a thread session that another user owns or started.
2. A chat is connected to the owner's computer.
3. The project has more than 5,000 sessions.

The refused request deleted nothing. Sessions that an earlier request for the same project deleted stay deleted.